An editor at a contract research firm wants a quick way to check whether a draft protocol's bibliography is balanced or missing a whole type of citation. The draft came from Anthropic's clinical-trial-protocol skill (anthropics/healthcare repository), whose Step 4 tells Claude to sort Section 11, References, into six lettered categories, each with a target count:

- A. FDA guidance documents: 5-10
- B. Similar clinical trials: 10-20
- C. Device-specific references: 5-10, only if the intervention is a device
- D. Background literature: 10-20
- E. Intervention documentation: 2-5
- F. Regulatory references: 5-10

The overall target is 30-60 references. Category C is conditional, so the editor should not flag its absence in a drug protocol. Categories A and B are drawn from the skill's first, research phase.